One way for Claude to wait on a build or a deploy is to sleep and then check back. Claude Code offers another approach, where a background command reports its output line by line and Claude responds when something happens. That approach is the Monitor tool, which Claude can use instead of the sleep-and-check pattern.